**The Create button on the full-page scheduled task form**

**Create** finishes the full-page **New scheduled task** form, one of the ways to set up a Claude Code cloud scheduled task (a saved prompt, repositories and connectors that run automatically; research preview). When the button is unavailable, hovering over it reveals what the form is still missing. Clicking it opens the new task's detail page. If the task has an API trigger, an **API token** dialog also opens after the click. That dialog displays the token a single time, so copy it right then.